**Q: Which mod event lets me count tool use in Claude Code without blocking anything?**

Use `tool.call`. It runs each time Claude is about to use a tool, so your hook sees the call before the tool runs. A mod is a Claude Code plugin whose JavaScript or TypeScript hooks module registers event handlers, called hooks, through `on`. This module keeps a count:

```javascript
let calls = 0

export function register(on) {
  on('tool.call', async ($, e, next) => {
    calls += 1
    return next(e)
  })
}
```

Returning `next(e)` lets the tool run as usual, because `next` passes the event to the other mods and then to Claude Code's own behavior. The `e` argument carries the event's input as plain data, such as the tool call's name and arguments. Use Claude Code v2.1.287 or later.